Will months of notes on a family history project vanish when an older model is taken off the menu? A retired nurse on the Free plan asked this about her conversations with Claude Sonnet 4.6. Anthropic addressed the worry in its claude.com changelog entry of November 24, 2026, which announced that Sonnet 4.6 would leave the model selector on December 8, 2026 for Free, Pro, Max, and Ultra plans. The entry stated, "Nothing is deleted." From December 8, it said, Sonnet 4.6 chats would start moving to Claude Sonnet 5.5 or to the user's default model as the user continued them. Her notes would therefore remain, and a different model would take over when she wrote again. Anthropic added that some chats would not switch on their own and advised picking Sonnet 5.5 in each one before December 8.